**Q: What does a design playground from the Playground plugin look like on screen? Where do the controls go?**

The design-playground template, which belongs to the playground skill in the Playground plugin (anthropics/claude-plugins-official on GitHub), splits the page into two columns. The left column holds the controls, sorted into five groups: Spacing, Color, Typography, Shadow/Border and Interaction. The upper part of the right column is a live preview of the component or layout being designed, rendered either inside a mock page or as an isolated card. Under that preview sits the prompt output, the generated text describing the chosen design, along with a "Copy Prompt" button. The user adjusts the controls, looks at the result and copies the prompt back into Claude.